Console Admin API keys, created in Claude Console, can't call the Compliance API's content and directory endpoints, such as chats and files. Those endpoints require scopes that only a Compliance Access Key created in claude.ai can carry. A call made with a Console Admin API key returns a 403 that names the scope the endpoint family requires: `read:compliance_user_data` for families such as chats and files, or `read:compliance_org_data` for families such as roles and groups.